**Can I revoke the old tunnel CA first and roll out the new one afterward? I assumed there's a grace period.**

There isn't one. Revoking a certificate authority (CA) on a Claude Enterprise MCP tunnel makes requests fail immediately on every install that still uses it. They keep failing until an Owner adds that CA back or you replace it.

Reverse your order. Get each install serving the new certificate, then test the tunnel with a tool call. When the test passes, ask an Owner (the Owner or Primary Owner role) to revoke the old CA. They open the tunnel from **Organization settings > Tunnels** in claude.ai and, under **Certificates**, pick the entry matching the old fingerprint that you recorded at the start of the replacement.